**Must I parse the JSON body of an Inference hooks request just to get an ID for idempotency?**

No, the headers already carry one. Anthropic sets `webhook-id` to a value unique to the delivery, and it equals the `request_id` field in the body, so your AI security server (the HTTPS service a Claude Enterprise organization runs to return verdicts) can use it as the idempotency key. It is also the first component of the signed payload.

Read it without regard to case. Anthropic sends header names in lowercase, but a proxy between Anthropic and your server is free to re-case them. In Python, normalize the names first:

```python
lowercased = {name.lower(): value for name, value in headers.items()}
message_id = lowercased["webhook-id"]
```

Look up `webhook-timestamp` and `webhook-signature` the same way.